Two report types, one on alert insights and one on user impact, can be generated from New Relic data inside Claude. Claude can also examine the impact of a deployment and analyze errors, logs, transactions and golden metrics. All of these analysis and reporting capabilities are listed for the New Relic connector, the Claude marketplace integration that works with a user's live observability data.